# Questions and answers about chat channels for Claude Code

A Claude Code channel is an MCP server that pushes events, including chat messages, into a session. The feature is in research preview, and Team and Enterprise organizations must explicitly enable it.

**Do I have to write code to reach Claude Code from a chat app?**
Not if an existing channel fits. The research preview includes Telegram, Discord, iMessage and fakechat, and you can use any of them in place of building your own.

**Does a Telegram or Discord channel need a public URL?**
No. The plugin runs on your machine and polls the platform's API for new messages. A direct message to your bot is picked up by the plugin and passed along to Claude, so nothing has to be exposed.

**If I build my own channel, am I tied to Bun?**
Bun, Node and Deno all work. The only hard requirement is the `@modelcontextprotocol/sdk` package together with a Node.js-compatible runtime.

**Can I approve Claude's tool use while I'm away from the terminal?**
A channel can offer this through permission relay, which forwards permission prompts to the channel so that you approve or deny tool use remotely. Relay is something a channel opts in to, and it is meant for a channel with a trusted sender path.

**How does Claude answer me in the chat?**
Chat bridges are two-way channels. Besides forwarding incoming messages, they expose a reply tool, and Claude uses that tool to send messages back.